**Where does the code actually run, and for how long?**

*"Unified Claude on a Team plan: is there one shared sandbox per user? Does it stay up forever?"*

Neither. In the unified Claude experience (Chat and Cowork unified in Organization settings), each chat that needs a cloud environment gets its own isolated virtual machine, managed by Anthropic. That environment is where longer tasks run, such as executing code or working with files.

The machine doesn't run continuously. After a few minutes idle, it is stopped and its disk is saved as an encrypted snapshot. The environment also has a fixed lifetime: it expires 30 days after it was created. The 30 days are counted from creation, not from the last time someone used the chat.